`disableAllHooks` is a Claude Code setting that turns off every mod you installed, a mod being a plugin whose event handlers run inside Claude Code. Set it in `~/.claude/settings.json`:

```json
{
  "disableAllHooks": true
}
```

Your settings hooks (the hooks configured in a settings file) and your custom status line stop too. What your organization manages keeps running. A settings file in the project can override your `true`.